**Q: I declared my tool with `async def` and `@beta_async_tool` in the Claude Python SDK. That means I'm using async tools and Claude won't be blocked on slow calls, right?**

That mixes up two things with similar names. `@beta_async_tool` with `async def` is how you define a tool for the Python SDK's async client, and it concerns only your own code. Async tools is a separate Messages API feature that lets Claude continue working while a slow tool is still executing, and it has no connection to whether a function is async. Under the tool runner (the beta SDK helper that automates the tool-calling loop), Claude waits for every tool's result however the function is declared. Getting the Messages API feature requires a loop that you write yourself.